After you update a Claude Code plugin, one of its entries in `claude plugin list` may still read version `unknown`, because each update run touches only a single scope's block. Read the `Scope:` value in the unchanged block and rerun with it. For project and local scope, the command has to be run inside every project folder that uses the plugin. A project-scope block is fixed with the `--scope` flag of `claude plugin update`:

```shell
claude plugin update formatter@my-marketplace --scope project
```